# Choosing what to display while Claude Opus 5.6 or Claude Sonnet 5.6 thinks

A streaming interface on the Claude API has to fill the time in which Claude reasons before it answers. The `display` value of the thinking configuration decides what text the `thinking_delta` stream events carry, and the right choice depends on what the user needs to see.

| The user should see | Request |
| --- | --- |
| A summary of the reasoning, after it is done | `display: "summarized"` |
| What Claude is working on during the reasoning | `display: "titles"` |
| How much reasoning has happened so far | The `thinking-token-count-2026-05-13` beta header |

**Summaries** suit a panel that users read afterward. They are a poor live indicator on Claude Opus 5.6 and Claude Sonnet 5.6, where a block's summary is held until that block's reasoning ends. Searching for a parameter that makes it stream sooner is wasted effort, because none exists.

**Thinking titles** answer the question of what Claude is doing. Request them instead of summaries. With `"titles"`, each `thinking_delta` event that has text carries one title.

**The estimated token count**, a beta feature, answers the question of how much. Its header puts an `estimated_tokens` field on `thinking_delta` events.

On Claude Opus 5.6 and Claude Sonnet 5.6, the count works with every `display` value, so it can accompany titles or fill the wait before a summary. An app that also calls other models should note one limit: on those models, `"summarized"` is the one value that yields no estimates.